# Briefing: building your own call controls with the Zoom Video SDK

**Context.** Anthropic's knowledge-work-plugins repository on GitHub contains a partner-built Zoom plugin for Claude. Its custom video use-case guide, whose primary skill is zoom-video-sdk, is about branded video apps that run on Zoom's infrastructure with the developer's own UI and user experience.

**Why controls matter here.** According to the guide, the Zoom Meeting SDK brings Zoom's UI, Zoom branding, Zoom meetings and full Zoom features. The Zoom Video SDK instead offers your custom UI, your branding, video sessions and core video features. The guide accordingly lists custom controls among its common tasks.

**Mute.** The pattern is to read the current state and then call the opposite action on the media stream.

```javascript
async function toggleMute() {
  const stream = client.getMediaStream();
  const isMuted = stream.isAudioMuted();

  if (isMuted) {
    await stream.unmuteAudio();
  } else {
    await stream.muteAudio();
  }

  updateMuteButton(!isMuted);
}
```

**Camera.** The check is `stream.isCapturingVideo()`. A running camera is turned off with `stopVideo()`. Turning it back on takes two calls, `startVideo()` followed by `renderVideo()`, which redraws the local video.

**Devices.** Listing and switching live on different objects. `ZoomVideo` lists the hardware:

```javascript
const cameras = await ZoomVideo.getCameras();
const mics = await ZoomVideo.getMicrophones();
const speakers = await ZoomVideo.getSpeakers();
```

The media stream makes the change, using `stream.switchCamera(deviceId)` for cameras and `stream.switchMicrophone(deviceId)` for microphones.